**Q: Which law governs a given data subject request? How does the compliance-check skill in Anthropic's legal plugin work that out?**

A: Three questions drive that step in the compliance-check skill of Anthropic's Legal Productivity Plugin. Where is the data subject, the person whose data is at issue, located? Which laws apply based on your organization's presence and activities? What are the specific requirements and timelines? More than one regulation can apply, since the step is titled "Identify applicable regulation(s)". It comes second in the skill's intake process, after identifying the request type. The skill warns that regulatory requirements change frequently, so current requirements should always be verified with authoritative sources.